`roles/claude.viewer` includes `environments.get`, and that one IAM permission opens three work-queue routes on Claude Models on Google Cloud (Anthropic managed):

```
GET /v1/environments/{environment_id}/work
GET /v1/environments/{environment_id}/work/stats
GET /v1/environments/{environment_id}/work/{work_id}
```

With them, a Viewer can read the queue, its statistics and an individual work item. One route is excluded despite using `GET`: `GET /v1/environments/{environment_id}/work/poll` requires `environments.processWork`, a permission the Viewer role lacks.